Claude Code's prompt spell checking depends on an external checker program (aspell, hunspell or ispell) and underlines nothing when it can't keep that checker running. Three situations cause this. First, no checker is installed, or the program named in the `checker` field of the `spellcheck` setting is missing. Second, the checker fails twice in a row. Third, the checker takes more than 15 seconds to answer on three occasions. Spell checking is also off by default, so `enabled` has to be `true` before any of these cases apply.